**Full conversation history during model switches**

The full conversation history, thinking blocks included, is what an application should keep sending when it changes models partway through a conversation. For requests to any other model besides Claude Opus 5.6, the API drops the thinking blocks (the stored reasoning) that Claude Sonnet 5.6 produced. Those blocks still have a use. When the conversation returns to Claude Sonnet 5.6 with them in the history, that model can read them again.